**Q: I'm new to agent-driven migrations. What do I prepare before anything gets translated, and does the order matter?**

Step 1 of Anthropic's six-step code migration process (published July 16, 2026, for Claude Code) builds three foundations:

- A **rulebook** that says how to translate the code.
- A **dependency map** that orders the implementation workstreams.
- A **gap inventory** that lists places where code must be refactored rather than just translated.

Order does matter for two of them. The rulebook must come before the gap inventory, because the inventory is defined by what the rulebook's defaults won't cover. The rulebook and the gap inventory are then tested together in a joint audit.